**Agent SDK callback timeout on UserPromptSubmit**

*In my Agent SDK app, a slow callback hook on `UserPromptSubmit` caused the prompt to be rejected. With a shell hook in Claude Code the prompt went through anyway. Why the difference?*

An Agent SDK callback hook on `UserPromptSubmit` that reaches its timeout blocks the prompt and produces a message naming the hook and the timeout. The reason is that a callback at that point can be acting as a policy gate, which must not fail open, meaning it must not let a prompt pass only because the check didn't finish. The session itself continues.

Command hooks (other than those run with `async: true`), HTTP hooks, and MCP tool hooks are canceled at timeout, and the prompt still reaches Claude unless `onFailure: "block"` is set.